`disableCommandPluginSources` is a Claude Code managed setting that, when `true`, blocks `headersHelper` commands, the commands that generate HTTP headers for plugin archive downloads:

```json
{"disableCommandPluginSources": true}
```

A second managed setting, `allowManagedHooksOnly`, blocks those commands as well, unless `disableCommandPluginSources` is explicitly `false`. Neither block reaches a marketplace that managed settings themselves declare; Claude Code still runs the command for that marketplace.